**Counting model calls and noticing a compacted context**

How many times did the model run during a Claude Managed Agents session? Each inference is marked at both ends: its start produces `span.model_request_start` and its completion produces `span.model_request_end`, so a dashboard can tally requests from those markers. A related question is whether the conversation context was compacted along the way. The session answers that with its own event type, `agent.thread_context_compacted`.